Priya Raman builds internal dashboards at a university that uses Claude Enterprise. She has seen the page where the university's Claude settings are compared with Anthropic's recommendations, and she wants her dashboard to pull those findings by program instead of having someone read them off a screen.

That page is the security center, in Organization settings, which became available in beta for Claude Enterprise on November 5, 2026. It shows Claude's security settings for chat, Cowork, and Claude Code and compares them with Anthropic's configuration best practices. Organizations with the Compliance API can read the same results through the API. Priya's first step is to confirm that the university has the Compliance API, since programmatic access depends on it. If it does, her dashboard can read through the API the same results that Owners and the Primary Owner see on the page.